`low` and `medium` are the bottom two effort levels, and both allow Claude to skip reasoning under adaptive thinking, the Claude Platform feature in which Claude determines whether and how long to think. `low` keeps thinking to the minimum and drops it where speed matters most. `medium` gives a moderate amount and can omit it for routine questions. One warning applies to Claude Opus 5.6 at either level: asked for only a number, it occasionally skips steps and miscalculates. Have the model work out its calculations to prevent this.